Two years is the minimum in a sample retention clause for clinical trial documents, and it can be counted from either of two events. One is the last approval of a marketing application in an International Conference on Harmonisation (ICH) region, with retention continuing until no such applications are pending or contemplated in an ICH region. The other is the formal discontinuation of clinical development of the study intervention. Where local regulations require a longer period, the longer period applies. This customizable wording sits under 10.1.9.2 in `FDA-Clinical-Protocol-Template.md`, part of the clinical-trial-protocol skill in Anthropic's anthropics/healthcare repository.